**Code review: a sublease summarizer using the Anthropic Python SDK**

The submitted function takes a cleaned agreement as `text` and a list of topics as `details_to_extract`.

```python
import anthropic

client = anthropic.Anthropic()


def summarize_document(text, details_to_extract):
    details_to_extract_str = "\n".join(details_to_extract)
    prompt = f"""Summarize the following sublease agreement. Focus on these key aspects:

    {details_to_extract_str}

    Provide the summary in bullet points nested within the XML header for each section. For example:

    <parties involved>
    - Sublessor: [Name]
    // Add more details as needed
    </parties involved>

    If any information is not explicitly stated in the document, note it as "Not specified". Do not preamble.

    Sublease agreement text:
    {text}
    """
    response = client.messages.create(
        model="claude-opus-5-6",
        max_tokens=16000,
        system="You are a legal analyst specializing in real estate law, known for highly accurate and detailed summaries of sublease agreements.",
        messages=[{"role": "user", "content": prompt}],
    )
    return next(block.text for block in response.content if block.type == "text")
```

**Prompt order.** This matches Anthropic's example: newline-joined details first, the XML format with a `<parties involved>` sample next, and the agreement last.

**Gaps and openings.** The prompt gives Claude a fixed label, "Not specified", for anything the agreement doesn't state explicitly. It also says "Do not preamble."

**Tags.** Wrapping each part of the summary in XML tags lets later code parse the parts out separately, and every summary follows one pattern.

**The call.** Claude Opus 5.6, a `max_tokens` of 16000 and the real estate analyst `system` prompt all follow Anthropic's pattern. The return line checks `block.type` and takes the first text block.

**Suggestion.** If readers want a different style, edit the prompt. Its wording can steer Claude toward longer or shorter output, more or fewer technical terms, and a higher- or lower-level view.